**Are there cases where the standard removal steps for a Claude Enterprise MCP tunnel are the wrong thing to run?**

Check for three situations before you begin, since removal is permanent.

- **You suspect a compromise.** Use the procedure for responding to a compromised MCP tunnel in place of a normal removal.
- **The tunnel lives on elsewhere.** When another cluster or host will keep serving it, follow the procedure for removing one cluster or host.
- **The tunnel dates from the research preview.** Read "Upgrading from research preview" first. You can recognize such a tunnel by its page in claude.ai: it carries a **Beta** badge, shows **Beta token**, or has no **Connect tokens** section.

When none of these describes your tunnel, carry out the full removal.